**Q: I assume updating a workspace through the Anthropic Go SDK sends a PATCH or PUT. Is that right, and how do fetch and list look?**

It sends a POST. On the beta service `client.Beta.Organization.Workspaces`, `Update` uses POST and `Get` uses GET on the same path, /v1/organizations/workspaces/{workspace_id}. Both take the workspace ID plus a params struct, and both return `*anthropic.BetaWorkspace`. `List` takes no ID, calls GET /v1/organizations/workspaces and returns `*pagination.Page[anthropic.BetaWorkspace]`.

```go
// getParams:    anthropic.BetaOrganizationWorkspaceGetParams
ws, err := client.Beta.Organization.Workspaces.Get(ctx, workspaceID, getParams)

// updateParams: anthropic.BetaOrganizationWorkspaceUpdateParams
ws, err = client.Beta.Organization.Workspaces.Update(ctx, workspaceID, updateParams)

// listParams:   anthropic.BetaOrganizationWorkspaceListParams
page, err := client.Beta.Organization.Workspaces.List(ctx, listParams)
```

Even `Get` has the params struct as its third argument.